Web, desktop, and mobile are the three places where a person can collaborate with Claude on shared workspaces and long-running tasks through the product called Claude Cowork. If the question is whether Cowork is desktop-only, the answer is no, because desktop is one of three supported platforms alongside web and mobile.